On quiet days, a community garden planner's checker sees the same entry count in Anthropic's access log as the day before, prints "nothing new" and exits. It also treats a lower count as nothing new.

Both shortcuts hide the tampering that the check exists to catch. The Access Transparency transparency log (beta, Compliance API) is append-only, and each checkpoint, its signed statement, commits to all entries through a Merkle root hash. A smaller tree size than the saved one is a failure. An equal size passes only when the root hashes match.

```python
if new_size < saved_size:
    raise SystemExit("log shrank")
if new_size == saved_size and new_root != saved_root:
    raise SystemExit("same size, different root hash")
```

A larger size needs the RFC 9162 consistency proof from the saved size and root hash to the new ones. The comparison comes after the new checkpoint's origin line and signatures have verified.